**Q: Getting 422 from the Snowflake SQL API v2. That means my SQL failed rather than my HTTP request being malformed, yes?**

Yes. Snowflake returns `422 Unprocessable Entity` for SQL-level failures, such as a syntax error, an object that was not found, or permission denied on a table. The HTTP request itself was well-formed, but the statement failed. The snowflake-api skill in Anthropic's claude-tag-plugins repository advises reading the `message` and `sqlState` fields in the response body instead of retrying blindly. On a `422`, the `data` field is absent and `code`, `sqlState` and `message` carry the error.